**Comparison: two Garvan Institute researchers supported by Anthropic's AI for Science program**

Professor Joseph Powell and Professor Daniel MacArthur, both senior researchers at the Garvan Institute of Medical Research, received support through Anthropic's AI for Science program. Both work in genomics, with different aims. The entries below reflect what each told Anthropic.

| | Joseph Powell | Daniel MacArthur |
|---|---|---|
| Base | Garvan Institute | Jointly at Garvan and the Murdoch Children's Research Institute, in the Centre for Population Genomics, a joint initiative of the two |
| Central question | How genetic differences between people functionally act to cause disease | How genomics can improve medicine and be implemented equitably across different populations |
| Practical aim | Guiding the right therapies to patients and, most importantly, finding new drug development targets faster | Improving the diagnosis of genetic disorders |
| Resource or project | Genomic data on individual cells from tens of thousands of people, totalling hundreds of terabytes | A partnership with underrepresented communities across Australia so that they are represented in future genomic resources |
| Place of Claude | Accelerating the move from genetic findings to experiments and to the design of new treatments | Weaving complex types of information together for experts to use instantly and check against the evidence |

Each also summed up the benefit in his own terms. Powell spoke of "a dramatic speed-up in the time it takes to go from a genetic signal to a potential therapy." MacArthur stressed that the goal is not to replace expert human labor. He wants clinical curators to make more sense of more data at the right time, and he said that AI tools empowering human expertise are the only way to make diagnosis work at scale.